An instructor contributing a notebook to the Skills Cookbook in anthropics/claude-cookbooks worries about readers who run a cell, see nothing happen for a while, and assume it has hung.

The cookbook's guide, `skills/CLAUDE.md`, anticipates this. Creating files with Skills, the packages that let Claude produce documents such as Excel workbooks, takes longer than typical API calls, and users may think the cell is frozen. The guide's solution is to set clear timing expectations just before each file creation cell, with a markdown note like this one:

```markdown
**⏱️ Note**: Excel generation typically takes 1-2 minutes.
Be patient - the cell will show [*] while running!
```

The guide also marks as important that examples stay simple and focused, noting that well-scoped examples finish consistently in 1-2 minutes.